**Annotated terminal session: namespaces, Secrets, and certificate for self-hosted Claude Managed Agents**

This session prepares a Kubernetes cluster for the two Helm charts of self-hosted Claude Managed Agents. It assumes a `secrets.env` file, set to `chmod 600`, that holds `PG_PASSWORD` (from `openssl rand -hex 32`) and `UPSTREAM_KEY` (your Claude API key). An administrator has already created the PostgreSQL role `cma_server` with that password, granted the role to the current user, and created the database `cma_server` owned by it.

Each namespace is created and labeled in the same way:

```bash
kubectl create namespace cma-server
kubectl label namespace cma-server pod-security.kubernetes.io/enforce=restricted pod-security.kubernetes.io/enforce-version=latest
kubectl create namespace cma
kubectl label namespace cma pod-security.kubernetes.io/enforce=restricted pod-security.kubernetes.io/enforce-version=latest
```

The server's Secrets read their values from standard input:

```bash
source secrets.env
ENCRYPTION_KEY=$(openssl rand -base64 32)
kubectl -n cma-server create secret generic cma-server-db --from-env-file=/dev/stdin <<EOF
PGPASSWORD=$PG_PASSWORD
EOF
kubectl -n cma-server create secret generic cma-server-keys --from-env-file=/dev/stdin <<EOF
CMA_SERVER__API_KEY=$(openssl rand -hex 32)
CMA_STORE__CREDENTIALS_ENCRYPTION_KEY=$ENCRYPTION_KEY
EOF
kubectl -n cma-server create secret generic cma-server-upstream --from-env-file=/dev/stdin <<EOF
ANTHROPIC_API_KEY=$UPSTREAM_KEY
EOF
```

At this point you save a copy of the encryption key outside the cluster and delete `secrets.env`. The database password remains available in `cma-server-db`.

Next comes the certificate served by the dispatcher, the component that gives each session a sandbox pod. The sandboxes trust this certificate:

```bash
(umask 077 && openssl req -x509 -newkey ec -pkeyopt ec_paramgen_curve:P-384 -pkeyopt ec_param_enc:named_curve -nodes -days 825 \
  -subj "/CN=cma-dispatcher.cma.svc" \
  -addext "subjectAltName=DNS:cma-dispatcher.cma.svc,DNS:cma-dispatcher.cma.svc.cluster.local" \
  -keyout tls.key -out tls.crt)
kubectl -n cma create secret tls cma-dispatcher-tls --cert=tls.crt --key=tls.key --dry-run=client -o yaml | kubectl apply -f - &&
kubectl -n cma create configmap cma-dispatcher-ca --from-file=ca.crt=tls.crt --dry-run=client -o yaml | kubectl apply -f - && rm -f tls.key
```

The `&&` chain means that `tls.key` is removed from the machine only after both the TLS Secret and the ConfigMap have been applied in `cma`.